**Does the agent know which branches it's allowed to push to?**

I configured the allowed branches on my self-hosted Claude Managed Agents server, so I left the branch name out of my prompt. Was that a mistake?

**Answer:** Yes, put the branch name in the prompt. Your self-hosted server names the allowed branches to the agent only after it refuses a push, so it doesn't give the agent that list up front. Pick a branch that matches `git.allowed_push_refs`, the setting that lists pushable branches. If that setting contains `refs/heads/agent/`, your prompt could say: "Fix the failing tests and push your changes to `agent/fix-tests`."